Claude Platform on AWS is one of two platforms, along with the Claude API, that list streaming refusals for both the Messages API and Managed Agents. A streaming refusal is a response that a safety classifier stops while it streams. On each of these platforms the status is Available in the Messages API and Beta in Managed Agents, and both entries cover all models. The other platforms, including Amazon Bedrock, Microsoft Foundry and Claude Models on Google Cloud, list the Messages API only.